**Context window size on paid Claude plans**

The context window is the amount of content, counted in tokens, that Claude can take in. On the paid plans (Pro, Max, Ultra, Team and Enterprise) it has no single size. Two things set it: the model, and the product in which that model runs, whether chat with Claude, Claude Code or Claude Cowork. Claude Opus 4.6 shows the spread. It offers 500K tokens in chat and 200K tokens in Claude Cowork. In Claude Code it reaches 1M tokens when `claude-opus-4-6[1m]` is selected with `/model`, which on Pro requires usage credits to be enabled.